Retention, revenue or referral: when a specific and identifiable group of users keeps returning to a product, pays for it, or tells other people about it because they find it valuable, a startup has proof of product-market fit. Genuine evidence of that kind is what allows a founder to leave the minimum viable product (MVP) stage, according to the exit criteria in the Founder's Playbook, Anthropic's guide for AI-native startups.